# Two switches, two machines: who decides whether the corporate launcher is used

Claude Desktop on 3P starts a Code session through an organization's corporate launcher (its program for starting Claude Code) only when two settings are in place, and over SSH they live on different machines.

The first setting says which launcher to run, and it belongs where the session runs. For a macOS or Linux host over SSH, that is the host's Claude Code `managed-settings.json` file or `managed-settings.d` folder, not a configuration profile, and the connecting device may be any device, Windows included. For a session on a macOS or Linux device, it is that device's Claude Code managed settings, not server-managed settings or the user's own.

The second setting, `claudeCodeProcessWrapperEnabled`, is in Claude Desktop's configuration and must be `true`. Otherwise Claude Desktop starts Claude Code directly.

An SSH host's managed settings therefore can't make sessions use the launcher on their own. A device with the key `false` or missing, managed or unmanaged, disregards the launcher that the host names. If its inference credential is a kind refused on a remote host, Claude Desktop refuses the SSH session at the start. With any other kind, the engine starts directly on the host, using that credential or the user's AWS or Google sign-in there.

Administrators keep users from turning the launcher off by setting `claudeCodeProcessWrapperEnabled` in the device's managed profile, which users can't change, alongside the other app-behavior keys in use. A profile that sets any key other than an app-behavior key also requires keeping the device on its managed profile. And if the managed profile sets `bootstrapUrl`, the bootstrap server must return `claudeCodeProcessWrapperEnabled` as well, since a response that omits it turns the launcher off.